Anyone searching the body of a Claude for M365 diagnostic log record for the user's words, the document's contents, or the wording of an error will not find them there. These warning and error records, which the Claude add-ins for Excel, PowerPoint, Word, and Outlook export to your OpenTelemetry collector, use a fixed message taken from the add-in's code as their body. A failed tool call in the main conversation, for instance, yields the body `tool_execution_failed`.